Mei's inventory script records an Amazon Resource Name (ARN) for every resource her team creates. For their agent memory containers it crashed on an empty value, and a colleague assumed the field pointed to an IAM role.

The field in question is `resource_arn` on a memory store, part of the Managed Agents beta of the Claude API on Amazon Bedrock. It holds the ARN of the memory store itself, not of an IAM role; the role that created a store appears, for example, under `created_by`. The value is at most 512 characters long and never changes, so Mei can record it once. It is null for a store that was created without one, and the example response to `POST /anthropic/v1/memory_stores` shows `"resource_arn": null`. Her script needs to accept null there.